**Q: Say I narrow a policy-diff run by leaving something out. What happens to that caveat once the results move on to gap tracking?**

It travels with them. In Anthropic's regulatory-legal plugin, the policy-diff skill tells Claude to pass this warning to the `gap-surfacer` skill: "This diff was scope-limited. Do not represent it as a complete compliance picture." The scope-limitation banner, which discloses that part of the policy was excluded at the user's request, must appear verbatim on any gap tracker entry derived from the diff. Claude is also told to explain what the exclusion means. The skill's example is vendor management: excluding it means the diff will show "no policy addresses vendor management", which the skill calls worse than showing the gap.